**Code review: terminal setup for a Docker Compose restore of self-hosted Claude Managed Agents**

A teammate proposes these commands to leave only PostgreSQL running before loading a database backup. The stack uses an extra file, `docker-compose.egress.yml`, and has a custom project name.

```bash
export COMPOSE_FILE=docker-compose.egress.yml
docker compose down
docker compose up -d --wait postgres
```

**Comment 1: API variables can reach the server.** If the terminal holds `ANTHROPIC_BASE_URL`, `ANTHROPIC_API_KEY` or `ANTHROPIC_AUTH_TOKEN`, Compose hands the values to your server, and the server uses them for model calls. Unset all three.

**Comment 2: idle cleanup can return.** The restore needs idle cleanup turned off, and a value of `CMA_SANDBOX_WORKSPACE_KEEP` in the terminal can switch it back on. Unset that variable too.

**Comment 3: `COMPOSE_FILE` is incomplete.** With extra Compose files, the variable must list every file, including `docker-compose.yml` and any `docker-compose.override.yml`.

**Comment 4: the project name is missing.** A custom name has to be exported as `COMPOSE_PROJECT_NAME`.

**Comment 5: directories are unspecified.** `docker compose down` runs where the stack was last started, which is the old release's directory if a redeploy failed. Everything afterward runs in the old Compose directory.

The revised setup, with the project name exported alongside it:

```bash
unset ANTHROPIC_BASE_URL ANTHROPIC_API_KEY ANTHROPIC_AUTH_TOKEN
export COMPOSE_FILE=docker-compose.yml:docker-compose.egress.yml
unset CMA_SANDBOX_WORKSPACE_KEEP
```

In the Compose directory where the stack last started:

```bash
docker compose down
```

In the old Compose directory:

```bash
docker compose up -d --wait postgres
```

Keep this one terminal open and run every `docker compose` command of the restore in it.